A technical trainer has ten minutes at a team meeting to change how developers talk to their AI coding helper. She wants one image that people will remember when they sit down to type.

Stripe's developer infrastructure team found one, as reported in Anthropic's Claude Code case study. The team taught engineers to think of AI as a "new, capable engineer that knows all the programming languages but lacks business context, doesn't understand your codebase, and doesn't know the Stripe way of doing things." The model was needed because engineers had been treating assistants as replacements and giving them too little context. It changed how they prompted. They learned to supply context in three ways: pointing to documentation, showing example code, and explaining architectural patterns.